# Decision guide: when the Claude Code Champion kit is the right resource

The Claude Code Champion kit is a playbook with a specific reader in mind: an engineer who advocates Claude Code internally, meaning to colleagues inside the same organization. Use the cases below to check whether it matches your situation.

**You want to tell coworkers about Claude Code and are unsure what to pass along.** The kit fits, because what to share is one of its three subjects.

**Teammates bring you their questions about Claude Code.** This case is covered as well. How to answer questions is the second subject of the playbook.

**You would like more people on your team to use Claude Code.** The third subject, how to grow adoption on your team, addresses that goal directly.

If any of the three descriptions applies to you, the next decision is where to read. The Champion kit itself lives on claude.dev, at https://claude.dev/champion-kit/. The Claude Code documentation also has a page titled "Champion kit", at https://code.claude.com/docs/en/champion-kit, which describes the playbook in one sentence and links to the claude.dev address. Either route leads to the same material. Going to claude.dev opens the kit directly, while starting in the Claude Code docs takes one extra click.